Several times a day, Kofi copies a short-lived token out of his team's vault, pastes it into his shell, and restarts Claude Code. He already has a script that prints a fresh token.

Claude Code can call that script itself through the `apiKeyHelper` setting, which runs your own command to produce the credential sent with model requests. It's meant for dynamic or rotating credentials like his:

```json
{
  "apiKeyHelper": "/bin/generate_temp_api_key.sh"
}
```

The command runs through the system shell, which is `/bin/sh` on macOS and Linux and `cmd` on Windows, so it has to be written for the shell of the machine it runs on. Claude Code takes the command's output and sends it in two headers, `X-Api-Key` and `Authorization: Bearer`.